Once a step fails midway through a multi-action response from Claude's computer use toolset (`computer_toolset_20260801`), every later step is left unexecuted and needs a standard reply. Each such `tool_result` sets `"toolset_name": "computer"` and `"is_error": true`, and its content must be exactly `Not executed: an earlier computer action in this turn failed.` Do not carry the sentence over to the browser use tool, which uses different wording for the same purpose. This fixed message is the computer use halt text.